**Zoom Windows Meeting SDK: what's the recipe for wiring up a feature?**

Three steps, as the architecture guide in the Zoom plugin (Anthropic's knowledge-work-plugins repository) lays them out, and the guide says every feature follows them. First, get the feature's controller or helper, which the guide labels the singleton pattern. Second, implement the feature's event listener interface so your code receives callbacks; this is the observer pattern. Third, register that listener with the controller and call the controller's methods. For audio, steps one and three look like this, where `MyAudioListener` is the class written in step two:

```cpp
IMeetingAudioController* audioCtrl = meetingService->GetMeetingAudioController();
audioCtrl->SetEvent(new MyAudioListener());
audioCtrl->MuteAudio(userId, true);
```